Editing an agent in Claude Managed Agents never rewrites what was stored before. A developer who creates an agent, swaps its system prompt, and later replaces its tool list ends up with three separate configurations numbered 1, 2 and 3, and the first two stay exactly as they were. Each number was added by creation or by a `POST /v1/agents/{id}` request that made a real change. This behavior is agent versioning: immutable versions, counted in sequential integers, in an append-only history.